**`scope` on the Microsoft 365 entry**

`scope` is a string attribute of the `microsoft365` entry in `managedMcpServers`, the key for org-pushed MCP servers in Claude Desktop on 3P (third-party). It defines what the built-in Microsoft 365 server may request when a user signs in. Leaving it blank is valid: the server then requests Desktop's default set of read scopes.